"Delete role" is the command in a custom role's menu button on Claude Enterprise plans. Selecting it removes the role's permissions from all groups it was assigned to. Members in those groups lose the permissions that the role granted, unless another role in their chain also grants them. A member's chain here is the set of custom roles that reach the member through group memberships. Custom roles are managed in Organization settings > Roles.